**Matchers in Claude Code mods**

A matcher is the filter that limits which events a Claude Code mod hook handles. It goes in as the second argument to `on`, between the event name and the handler function. The matcher is an object, and Claude Code compares its fields with the fields of the event. The hook runs only if every field matches. In this JavaScript line, `{ tool: 'Bash' }` is the matcher and `hook` is the handler function:

```javascript
on('tool.call', { tool: 'Bash' }, hook)
```